**crm-autopilot: the final report in the log-call example**

The crm-autopilot skill in Anthropic's small-business plugin ends its log-call example with a report to the user. With the made-up sample data it reads:

> Logged call activity to Acme Q2 Expansion:
> *"Acme — technical deep dive" (30 min, 10:00am)*
> Created new contact: Ben Rivera (ben.rivera@acme.com) — associated to the deal.
> Call body is a placeholder — add your notes if you want them on the deal timeline.
> [HubSpot: Acme Q2 Expansion]

The report names the deal, describes the call, lists the new contact, flags the placeholder and points to the deal in HubSpot.